The Model Context Protocol (MCP) Skills Extension, as accepted in SEP-2640 (created 2026-04-23, Final status), adds `skills/list`, `skills/get` and the optional `resources/directory/read`, and it runs everything else on existing protocol surface. Each file of a skill is an ordinary MCP resource. As a result, a host that already treats MCP resources as a virtual filesystem can consume skills served over MCP identically to skills stored on the local filesystem.